**Confused by `default_config` versus `configs` on `agent_toolset_20260401`. Which one holds what?**

In Claude Managed Agents, `agent_toolset_20260401` is the built-in toolset you add to an agent's `tools` list. Its `default_config` holds the permission policy. Its `configs` is a list of per-tool entries, identified by `name`, where individual tools are switched off. With the Python SDK, the entry passed to `client.beta.agents.create` looks like this:

```python
{
    "type": "agent_toolset_20260401",
    "default_config": {"permission_policy": {"type": "auto"}},
    "configs": [
        {"name": "web_fetch", "enabled": False},
        {"name": "web_search", "enabled": False},
    ],
}
```

That configuration disables both web tools; turn them on only when the job needs the web. Under the `auto` policy, a call can pause for your approval. Answer `deny` when nobody is watching the run, and never answer `allow` to every paused call.